The `anthropic-ratelimit-input-tokens-*` and `anthropic-ratelimit-output-tokens-*` response headers report the Claude API's input and output token rate limits separately. `anthropic-ratelimit-input-tokens-limit` and `anthropic-ratelimit-output-tokens-limit` give the maximum tokens allowed within any rate limit period. `anthropic-ratelimit-input-tokens-remaining` and `anthropic-ratelimit-output-tokens-remaining` give the tokens left before being rate limited, rounded to the nearest thousand. `anthropic-ratelimit-input-tokens-reset` and `anthropic-ratelimit-output-tokens-reset` give the RFC 3339 time when each limit is fully replenished.